When an agent finishes grading a batch of coffee samples for an importer, the buyer asks which documents belong to that job. The developer has the job's `sesn_...` ID and is hunting for the call that turns it into a file list.

In Claude Managed Agents the job is a session, and its files are listed through the beta files client of the Claude PHP SDK:

```php
$files = $client->beta->files->list(
    scopeID: 'sesn_abc123',
    betas: ['managed-agents-2026-04-01'],
);
```

Two named arguments do the work. `scopeID:` holds the session ID, and `betas:` is an array containing `'managed-agents-2026-04-01'`. The path is `$client->beta->files`, whereas uploads go through `$client->files->upload()`. Listed files sit in `$files->data`, so the first one's ID is `$files->data[0]->id`.